At a farm-equipment rental company, the booking agent on the Claude API got quicker after the developer lowered effort and changed models. Yet roughly one request in a hundred still takes painfully long, and another round of the same tuning is on the calendar.

That slowest slice is the p99. Levers such as effort, model selection and turning thinking off shorten the typical task and its p90, but none of them bounds the slowest tasks. Limits, retries and hedges do that job.

Which one fits depends on why the slow tasks are slow, so the developer studies those tasks first. Among limits, the unit follows the problem: seconds when a user is waiting, calls when loops are the risk, and tokens when replies run long. Any limit is set above what healthy tasks need and checked on the eval.